`tracker-reader` is the worker in Launch Radar, a Managed Agent template in anthropics/claude-for-legal, that reads the launch tracker. Of the template's three isolation tiers, it is the only one that touches untrusted tracker content. Its tools are limited to `Read` and `Grep`, and its connectors to Linear, Jira (atlassian) and Asana are read-only. It returns a length-capped, schema-validated JSON list of launches.